**Checklist: read what comes back to the end customer of a Claude product**

When classifying a Claude Platform product as a promptable or non-promptable offering, look at what end customers (the product's users) can do and what they receive in return. This checklist goes through common kinds of output.

- **Code and explanations for any described task.** A coding assistant, where end customers describe any feature, fix, or script, is promptable.
- **Text on any subject the customer steers toward.** This is the output of an open-ended drafting tool, in which end customers request a document and then direct edits to any part of it. The tool is promptable.
- **A video of a described scene.** Output does not have to be text. A video generator that lets end customers describe any scene and returns a video of it is promptable.
- **Catalog listings only.** A retail shopping assistant is non-promptable because of limited output when it returns matching listings from your catalog, even though shoppers describe what they want in their own words.
- **Catalog listings plus Claude's unrestricted replies.** The same shopping assistant is promptable in this form.
- **Answers from help content, with everything else declined.** A support assistant that works this way is non-promptable.
- **Help answers, plus code or an essay on request.** Once end customers can also have the support assistant write those, it is promptable.

A bookstore illustrates the shopping pair. A shopper types "a short mystery for a train ride". Three matching titles from the catalog make a non-promptable result, while those titles shown beside an unrestricted reply from Claude make the assistant promptable.